A brand manager at a beverage company does much of her drafting with Claude. When a planning memo needs market figures, she leaves the chat, hunts through research reports and pastes the numbers back in. She wonders whether the market research her company already pays for could be reached from inside the conversation.

Euromonitor Passport, a connector listed among the plugins in the Claude marketplace, addresses this. It brings Euromonitor International's global market intelligence into Claude, so her questions can be answered from Passport while she works. The listing's tagline reads "Global market intelligence from Euromonitor Passport," and it has an "Add to Claude" button. She needs an active Euromonitor Passport subscription covering the industries and geographies she asks about, and possibly her Claude workspace administrator's approval, depending on company policy.